New to a team that builds a crop-advisory chatbot for farm cooperatives, Thabo Nkosi finds two strings in the configuration: `agent-memory-2026-07-22` and `context-management-2025-06-27`. He wonders whether a colleague appended the day that each line was added.

Nobody on his team chose those numbers. Both strings are names of Claude API betas, experimental features that a request enables through the `anthropic-beta` header. Beta names typically follow `feature-name-YYYY-MM-DD`, and the date tells when the beta was released.

Read that way, `agent-memory-2026-07-22` is a beta released on July 22, 2026, and `context-management-2025-06-27` is one released on June 27, 2025. The digits run year, month, day. Thabo should leave both values exactly as documented, because the Claude API returns a `400` error for an invalid beta name.